**Q: I'm new to this and keep seeing "desktop extension" and "remote connector" for Claude. Architecturally, what separates them?**

They differ in where the MCP server runs and how it is reached. A desktop extension is packaged as an MCP Bundle (MCPB), a `.mcpb` zip archive that Claude Desktop installs. Its server runs on the user's machine, communicates via stdio (standard input and output), and has access to local and internal resources.

A remote connector runs on the developer's servers, communicates via HTTPS, and is accessed through Anthropic's infrastructure.

So a tool that edits files on a user's disk fits the MCPB design, while an integration with a cloud service or public API on centralized infrastructure fits the remote connector design.